**Finding new connectors mid-analysis**

An analyst starts with sales figures, then asks about ad spend, then about refunds. The business-intelligence agent serving her runs on the Claude API, and its harness rebuilds the `tools` list at each change of topic, inserting the connectors for the new subject and removing the old ones. Adding or removing tools mid-session invalidates the prompt cache, so every topic change discards the cached prefix.

Tool search is the cache-safe route to dynamic discovery. Claude searches the available tool set and loads the schemas (the tool definitions) relevant to the current question. Those schemas are appended, not swapped in for existing ones, which preserves the prefix that is already cached.

The developer removes the list-rebuilding logic and lets Claude find the ad-spend and refund tools through tool search when those questions arrive.